The raw data pattern for the Zoom Meeting SDK on Electron, as written in the meeting-sdk skill of the partner-built Zoom plugin for Claude (anthropics/knowledge-work-plugins), consists of four ordered steps. An app first enables the raw data module after it has joined the meeting. It then subscribes to the relevant streams. Third, it transfers frames or samples through a controlled IPC (inter-process communication) or data path. Finally, it applies backpressure, buffering and clean shutdown handling.